Permission requests from the CLI can reach an application's own code even when that application calls `query()` with a plain string prompt in the Claude Agent SDK for Python. The requests travel over the control protocol, and stdin stays open for that purpose. Release 0.2.140 brought this support to the `can_use_tool` permission callback, widening its use beyond `ClaudeSDKClient`.